**Q: How do I tell Anthropic to trust tokens from GitHub Actions or our EKS cluster, and what URL does it want?**

Register a federation issuer (`fdis_...`). In Workload Identity Federation for the Claude API, an issuer registers an OpenID Connect identity provider with your Anthropic organization. It takes two settings: an issuer URL, and a JWKS source that says how Anthropic obtains the public keys for verifying JWT signatures.

The issuer URL must be the exact value of the `iss` claim in the provider's JWTs. Examples for GitHub Actions and EKS:

```
https://token.actions.githubusercontent.com
https://oidc.eks.us-west-2.amazonaws.com/id/EXAMPLE
```